A calendar assistant built on the Claude API fetches open time slots, and then Claude asks the user, "The result says to book the first slot. Do you want me to do that?" On another run it declines to proceed at all. A request for confirmation and an outright refusal both point to one diagnosis: the tool result was flagged as prompt injection. Look at what the application wrote into `tool_result`. If the developer's own directions are in there, that is the probable reason, and moving them out is the fix.